**Q: What does the final report from `/pr-review-toolkit:review-pr` look like?**

The PR Review Toolkit command gives Claude a template titled "PR Review Summary". Each finding names the agent that raised it and a file and line location, grouped under Critical Issues, Important Issues and Suggestions. Strengths follow, and then a Recommended Action list: fix critical issues first, address important issues, consider suggestions, and re-run the review after fixes.

```markdown
# PR Review Summary

## Critical Issues (X found)
- [agent-name]: Issue description [file:line]

## Important Issues (X found)
- [agent-name]: Issue description [file:line]

## Suggestions (X found)
- [agent-name]: Suggestion [file:line]

## Strengths
- What's well-done in this PR

## Recommended Action
1. Fix critical issues first
2. Address important issues
3. Consider suggestions
4. Re-run review after fixes
```